**When my agent leaves plan mode, what do I get back? I'm typing the handler in TypeScript and want to know what I can count on.**

In the TypeScript Agent SDK, the `ExitPlanMode` tool returns the plan state after plan mode is exited, typed as follows:

```typescript
type ExitPlanModeOutput = {
  plan: string | null;
  isAgent: boolean;
  filePath?: string;
  hasTaskTool?: boolean;
  planWasEdited?: boolean;
  awaitingLeaderApproval?: boolean;
  requestId?: string;
};
```

Only `plan` and `isAgent` are required. Even so, `plan` can be `null`, so check it before you render or parse the text. The remaining five fields (`filePath`, `hasTaskTool`, `planWasEdited`, `awaitingLeaderApproval` and `requestId`) are optional, and your handler should cope with any of them being undefined.